A test for a bike-rental chatbot points the Anthropic Java SDK at a fake server that always answers with a 503. The developer expects one hit per call, and the fake server counts three.

That count is the default behavior. With no extra configuration, the SDK retries certain errors up to two times, making three attempts in all. The errors it retries are:

- connection errors and timeouts
- 408 Request Timeout
- 409 Conflict
- 429 Too Many Requests
- 5xx server errors

A 503 belongs to the last group, so the test should expect three requests. The chatbot needs no loop of its own to get these retries on its calls to Claude. One exception applies: when a response carries an `x-should-retry` header set to `true` or `false`, the SDK follows that header instead of the status.